**Connecting a manufacturer's data to Claude: the steps TAMKO took**

When Anthropic asked David Humphreys, Chairman and CEO of the roofing manufacturer TAMKO Building Products, what practical first step he would recommend for adopting AI, he answered: "Data. Because AI is only as useful as what it can see." TAMKO's own data work, as he described it, breaks into four parts.

1. **Connect the systems that hold the company's information.** TAMKO linked Claude to SAP, Salesforce, the systems that record sensor data from its plants, and the SharePoint libraries that hold its manuals and procedures. The two techniques it used for these links were the Model Context Protocol (MCP) and Retrieval Augmented Generation (RAG).

2. **Put one knowledge base behind the connections.** A single knowledge base spans every TAMKO plant. It contains about 350,000 sensor tags and 47,000 documents.

3. **Tie access to the employee.** Humphreys called the setup secure by design: Claude can only see what the employee using it can already see.

4. **Build once for the whole company.** TAMKO began by building connections one plant at a time. It became clear that this would take too long, because the plants have so much in common, so the company built six shared connections to serve all of them instead.

Humphreys summed up the effect of this work in two sentences: "When AI knows your plants, you stop telling it what to do. It starts telling you."